**Q: I'm new to Nextflow. My nf-core pipeline stopped with exit code 1. I assume that's a memory problem and that these pipelines give up at the first failed attempt?**

Both assumptions are mistaken, according to the troubleshooting reference in the nextflow-development skill of Anthropic's bio-research plugin (knowledge-work-plugins repository). Exit code 1 is a general error, and its details are in the file `.nextflow.log`, so that log is the place to look. The codes listed as out of memory are different ones: 137, 143, 104, 134, 139 and 247.

On retries, the reference states that most pipelines automatically try again with 2x and then 3x resources before failing. It says "most pipelines", so the behavior is not claimed for every nf-core pipeline.